Production code stays free of the measurement setting when a team uses an eval to gauge reasoning loss on Claude models with preserved thinking, such as Claude Fable 5.2. These models' earlier `thinking` blocks become invalid after history edits, and the experiment needs the Claude API to drop such blocks instead of rejecting the request. The place to request that behavior for measurement is the configuration of the eval runner, and the setting placed there is `drop_block`.